**Blameless review: a timestamp in the system prompt**

*What happened.* Our Python travel-planning assistant calls the Claude Messages API and sends earlier `thinking` blocks back on later turns. A small helper rebuilt the `system` prompt before every request so that it began with the current time. Nobody regarded this as editing history.

*Why it mattered.* Preserved thinking ties each `thinking` block to its prefix, meaning the `system` prompt, the `tools`, and all messages ahead of the block. The block remains valid only while all three are left exactly as they were. A new timestamp on each request is a change to the `system` prompt.

*How we located it.* We opened the repository that assembles our requests in Claude Code and ran this subcommand of the `claude-api` skill:

```text
/claude-api preserved-thinking-migration
```

It proceeds through Scope, Find, Measure, Fix, and Report. Because its test requests and replays are real Messages API calls charged at the model's normal rates, it told us the cost and asked for approval before sending them. In the Find step it captured several multi-turn sessions from our own assistant, compared each request with the one that followed, and listed every spot in the code that altered the prefix. The timestamp helper was on the list, along with a function that trimmed `tools` mid-conversation.

*How it was repaired.* The skill took the edits one at a time. For each, it substituted the matching pattern from the guide "Change tools or instructions without failing the prefix check" and then measured again before moving on. Its closing report named each cause, the change made for that cause, and the counts before and after.